An agency that needs client reporting across its whole book, or a brand working with more than one account or marketplace, fits the audience named in one Claude marketplace listing for retail advertising. The plugin supports management of multiple accounts and multiple marketplaces, and moving from one brand or account to another happens within the conversation. It is called Adspirer Retail Media Ads, and it covers Amazon Ads and Walmart Connect.